The maker of a coding assistant has written a small tool that saves each outgoing request to disk and diffs it against the next one, hoping to learn why cached prompts stop being reused. The tool is tedious to maintain.

Cache diagnostics on the Claude API performs this comparison itself, using fingerprints: lightweight summaries made of hashes and token-count estimates. The sequence has four steps.

1. A request includes the `diagnostics` object, and the API stores a fingerprint keyed by the response `id`.
2. The following request sends that `id` as `diagnostics.previous_message_id`.
3. The API rebuilds the fingerprint for the new request and compares it with the stored one.
4. The response carries a `diagnostics` object describing the first point where the two requests diverge.

The application has only to carry the latest response `id` forward from each call to the next.